**One pass through the agent loop**

An application built on the Claude Agent SDK does not have to pass tool results back to Claude itself. Claude emits output, the SDK executes any tool calls in it, and the results flow to Claude automatically, with no handoff of control to the application's Python or TypeScript code. Each such pass through the loop, from Claude's output to the return of any results, is called a turn.